# Decision guide: starting and finishing Financial Modeling in initiating-coverage

Task 2, Financial Modeling, is the step of the initiating-coverage skill (equity-research plugin, Anthropic's financial-services GitHub repository) that extracts historical financials and builds an Excel model with projections and scenarios. Its detailed instructions are in `references/task2-financial-modeling.md`.

**Must Task 1 be finished first?** No. Task 1 (Company Research) and Task 2 can run in either order, and the research serves only as optional context.

**What financial data is available?** Access to it is required.
- Public company: the latest 10-K from SEC EDGAR.
- Private company: financial statements or available estimates.
- Otherwise: pre-extracted historical financials from the user.

**Which approach applies?** The skill has Claude select one before starting.
- Option A, the most common, applies when the numbers must be extracted. It draws 3-5 years of data from a 10-K or financial statements, and every line item of the three financial statements must be pulled.
- Option B applies when the user has provided a file. That file should contain 3-5 years of income statement, cash flow and balance sheet data.

**Is the model ready for valuation?** Task 3 (Valuation Analysis) requires Task 2's output. In the skill's execution order, Task 4 (Chart Generation) requires the outputs of Tasks 2 and 3, and Task 5 (Report Assembly) requires all earlier outputs. Tasks 3-5 must verify inputs before proceeding. The checklist ahead of Task 3 confirms that:
- historical financials were extracted or provided;
- the Excel file opens;
- all six essential tabs exist;
- 3-5 historical years are incorporated;
- projections extend 5 years forward;
- the Bull, Base and Bear scenarios are complete.